**Prompt review: a setup prompt for consulting case practice in Claude**

The following prompt, sent to Claude along with an uploaded case, is adapted from a Claude Academy example:

```
I'm practicing for consulting interviews. Set up this practice scenario for me—using the case I've uploaded, extract the data into a spreadsheet model with formulas and frameworks. Then, tell me what questions I should focus on.

After I finish my analysis and write my recommendation, I'll share it for feedback. Review it like a senior partner would: check my numbers, evaluate my logic, and tell me specifically what needs improvement.
```

**It delegates the repetitive part.** Claude can extract data from case materials, build financial models and analyze a user's work. Handing it the data entry and spreadsheet organization leaves the strategic thinking to the user.

**It names the deliverables.** The prompt asks for a spreadsheet model with formulas and frameworks, plus the questions to focus on. In the example, the resulting Excel model held a labeled data extraction sheet; calculation sheets for profitability by business line, margins and growth projections; templates for break-even analysis, market sizing and competitive positioning; scenario analysis with adjustable assumption cells; and a dashboard summary.

**It defines the review in advance.** "Like a senior partner" is spelled out as checking numbers, evaluating logic and stating specifically what needs improvement.

**A follow-up can go deeper on technique.** To learn how to apply a framework when tested or under pressure, the user can ask Claude to walk through one, such as a profitability tree (an analysis organized in branches and levels), covering the calculation at each branch and the insights to seek at each level.